Accepting terms that cover end customer traffic, then checking which end customers are eligible and dividing traffic into workspaces: an organization on the Claude API has these duties if it offers zero data retention (ZDR), in promptable offerings on certain models, to the customers who use Claude through its product or platform. Together they form the third, conditional step of setting up user profiles, the feature that distinguishes each end customer's traffic.